**Is there a ready-made image for Anthropic's Computer Use Demo, or do I have to build one myself?**

A prebuilt image exists. The Anthropic Computer Use Demo, which lives in the anthropics/claude-quickstarts repository on GitHub, runs as a Docker container, and its published image is:

```
ghcr.io/anthropics/anthropic-quickstarts:computer-use-demo-latest
```

The image path says `anthropic-quickstarts`, while the repository is named `claude-quickstarts`. The container can reach Claude in three ways: the Claude API, Bedrock or Vertex. The README's Claude API and Bedrock commands both run the prebuilt image, whereas its Vertex example builds an image locally first. Computer use is a beta feature, and the Beta API used in this reference implementation is subject to change.